**Q: My browser toolset is the last thing in `tools`, so that's where I usually set the prompt-cache breakpoint. I've just made its tools load on demand through tool search. Can the breakpoint stay?**

Move it. On the Claude Messages API, don't put `cache_control` on a client toolset entry (`browser_toolset_20260801` or `computer_toolset_20260801`) whose member tools use `defer_loading`. Deferred definitions are not part of the cached prefix, so that entry is the wrong place for the marker.

Set the breakpoint on a tool that isn't deferred, by adding this field to that tool's definition:

```json
"cache_control": { "type": "ephemeral" }
```

When the members don't defer, `cache_control` on the toolset entry itself is supported.